**Choosing which agent's versions to list on Amazon Bedrock**

To tell the Claude API on Amazon Bedrock which Managed Agents (beta) agent to list versions for, the caller puts that agent's ID in the URL path, between `/agents/` and `/versions`. With an ID such as `agent_011CZkYpogX7uDKUyvBTophP`, the request reads:

```
GET /anthropic/v1/agents/agent_011CZkYpogX7uDKUyvBTophP/versions
```

That segment is the string path parameter `agent_id`, and the List Agent Versions endpoint has no other path parameter.